**`Workflow` and `Workflow(<name>)` allow rules**

`Workflow` and `Workflow(<name>)` are permission rules that let a Claude Code dynamic workflow, a script that orchestrates subagents, start in `claude -p` or the Agent SDK, where no approval prompt is shown. Add one of these forms to your allow rules:

```text
Workflow
Workflow(<name>)
```

The bare `Workflow` form approves every workflow. The form with parentheses approves a single saved workflow, identified by its name in place of `<name>`.